GTM AI is, in the words of the ZoomInfo plugin listing in the Claude plugin marketplace, "the agent-native interface to ZoomInfo." GTM stands for go-to-market. The listing says that GTM AI connects Claude to "verified intelligence on 100M+ companies and 600M+ contacts," and that a user can then run go-to-market work from a single prompt.